The chief technology officer of a payments company is proud of a method that runs entirely on the company's own servers. She wants to file on it, until her lawyer asks how she would ever find out that a rival had copied it.

That is the question in Screen 5, detectability, of `/ip-legal:invention-intake`, a skill in the ip-legal plugin of Anthropic's claude-for-legal repository: "If a competitor were to infringe this invention, could you tell?" The skill says an invention practiced in secret, such as server-side processing, back-office operations or internal manufacturing techniques, may be better protected as a trade secret than as a patent. Its reasoning is that publishing a patent on an undetectable invention gives it to competitors in exchange for an asset that can never be enforced. The screen's verdict goes in the memo's Detectability row with one line of reasoning.